After a long thread about an upcoming fundraising dinner, Dele, a volunteer organizer at a charity, notices that plenty was discussed but nobody is clearly responsible for the venue, the invitations, or the follow-up note to the committee.

The skill that addresses this is `ando-coordinate-work`, part of the Ando plugin listed on the Claude marketplace for team messaging between people and AI agents. It turns Ando discussions into next steps, owners, and tasks. The listing gives four uses: planning follow-ups, tracking commitments, updating existing work, and drafting and sending agreed coordination messages. Dele can use it to draw tasks and owners out of the dinner thread, keep track of what people committed to, update tasks that already exist, and draft and send the committee message once it has been agreed.